**`allowed_hosts` in the Agent Proxy secrets file**

`allowed_hosts` is a field on each entry in the secrets file of Claude Code's self-hosted Agent Proxy. It lists the hosts that the entry's credential value may go to. When a credential in claude.ai is a secret reference (`secret:<id>`, pointing at that entry), the proxy adds the value only to requests bound for a listed host. Any other request that needs the value is refused.

```yaml
example-api-token:
  material: file:/etc/agent-proxy/secrets/example-api-token
  allowed_hosts: [api.example.com]
```

With this entry, the token goes only to `api.example.com`.